**Seeing tasks and Claude's workplace knowledge at a glance**

Users who want their tasks laid out as a board, along with a live look at what Claude has learned about their workplace, get both from one HTML file stored locally. A change can start on the board or in the file, since the two are kept in sync. This feature is the visual dashboard, one of three parts of the productivity plugin that Anthropic publishes in its knowledge-work-plugins GitHub repository.